**Two provider steps before writing Claude Tag resources**

A working provider has to exist before any Slack channel or workspace can be declared for Claude Tag in Terraform. The first step is installing Anthropic's Terraform provider. The second is giving it your Claude Enterprise organization's ID, since the beta Claude Tag API behind these resources serves Claude Enterprise organizations only. The ID belongs in the provider block, and the argument that receives it is `organization_id`.